**Q: When Claude Desktop fails to download Claude Code, I've always told my teammates to quit and reopen the app, since that's the only way to get it to try again. Is that still the right advice?**

A restart stopped being the only route. Claude Desktop v6.28899.2 (2026-11-19) improved recovery from a failed Claude Code download: the app began trying again on its own within minutes instead of waiting for a restart. Teammates on v6.28899.2 or later can leave Claude Desktop open for a few minutes after a failed download and let it retry. Your advice describes the earlier behavior, in which the app waited for a restart before another attempt.